**Q: A thin accent stripe on every slide seems like an easy way to tie a deck together. That counts as the recurring motif the pptx skill asks Claude for, doesn't it?**

It doesn't. The pptx skill in Anthropic's anthropics/skills GitHub repository does tell Claude to commit to a visual motif, meaning one distinctive element that is repeated and carried across every slide. It explicitly excludes a color bar or an accent stripe from that role.

Rounded image frames and icons in colored circles are the two examples it gives of a suitable motif. The instruction is to choose a single such element and stay with it for the whole deck.